**A conversation between two engineers about shrinking long histories**

*The app calls the Claude API with Claude Mythos 5.1, a model with preserved thinking: each replayed `thinking` block must match the conversation that produced it.*

**Priya:** I only summarize the first few turns once a chat gets long. How much can that hurt?

**Tom:** More than those turns. Edit an early turn once and all the thinking blocks after it become invalid. Every later request that replays one of those stale blocks fails on it again.

**Priya:** But the API compacts conversations too. Why is that allowed?

**Tom:** The check looks at the conversation as we sent it. Server-side threshold compaction and context editing are done by the API, so they are never treated as edits. Your summary is client-side compaction, which changes what we send, so it counts.

**Priya:** Our other service runs on the same model and has had no trouble.

**Tom:** It never alters anything it has already sent, directly or indirectly. An integration like that is unaffected.

**Priya:** How do I find out what else this one rewrites?

**Tom:** Run `/claude-api preserved-thinking-migration`. It is built for an existing harness, meaning request-building code like ours. It scans for our edits, uses the API's own response as proof, fixes one cause at a time and re-measures. You end up with a break profile and the changes.

**Priya:** And `migrate`?

**Tom:** That subcommand is the explanation. It describes the check and gives the append-only form of each edit.